**Q: Our plugin already includes the connector entry for our MCP server. One directory submission covers everything, right?**

Plan on two submissions. When you list a Claude plugin in the directory, submit the plugin as a plugin bundle, and also submit its MCP server as an MCP connector. The second submission brings things of its own: your organization gets the connector's listing and the connector's dashboard, and you gain the ability to pair the connector listing with the plugin listing. The plugin's connector entry still points at that same server, so the two listings describe one backend.